Two staff members who share a district email domain can't both have an application open, so a US K-12 district should agree beforehand on who submits it. The best choice is an administrator able to accept the K-12 terms for every staff member in the district. This one-application-per-domain rule governs applications for a Claude for Teachers organization, and Support handles any application problems.